The Safety Cases API, which lists, reads, and responds to Safety Cases that Anthropic sends an organization, is part of Enterprise Frontier Safeguards. Enterprise Frontier Safeguards is in beta and is available under the organization's agreement with Anthropic. The API itself has beta status on three platforms: the Claude API, Claude Platform on AWS, and Claude Models on Google Cloud (Anthropic managed). Getting access begins the same way on each of them, by turning on the Compliance API if it is off.